Halfway through a migration, Ibrahim loses track of what Claude still has left to do and scrolls back through the conversation to find out. He also hunts through folders for the instruction files that his project imports, and his team runs Claude Code through Vertex.

Claude Code 1.0.94 (August 27, 2025) contained a change for each of these. It added the `/todos` command, which listed the current todo items, so no scrolling was needed. It extended the `/memory` command to allow direct editing of all imported memory files, so Ibrahim can open them from inside Claude Code.

For Vertex, the release added support for global endpoints. That support applied to supported models only, so his team should not assume it covers every model.